**`thread_unsupported_request` and the SDK thread helper**

`thread_unsupported_request` is an error from message threads, a beta Claude Messages API feature. With default settings the SDK thread helper passes it on to the caller, as it does `thread_fingerprint_mismatch`. A helper created with `continue_unthreaded` handles `thread_unsupported_request` itself: that turn and all later ones go out without the `thread` field. The setting's spelling varies by language; TypeScript uses `unsupportedRequestBehavior: "continue_unthreaded"`, and Python looks like this:

```python
thread = client.beta.messages.thread(
    model="claude-opus-5-6",
    max_tokens=16000,
    unsupported_request_behavior="continue_unthreaded",
)
```